**Connector approvals during a scheduled task run**

A connector gives Claude access to a tool your team already uses, such as HubSpot or Amplitude. A scheduled task is a job Claude runs on a regular schedule, and it may use those connector tools. If one of them needs your approval during a run, there are two possible outcomes. The run may wait for your answer, or it may finish without that tool.